**A newly saved hook doesn't show up in Claude Code**

After you add a hook to a settings file, Claude Code usually detects the edit on its own, with no action from you. Allow a few seconds, then look at the hook list that `/hooks` opens. When the hook is still absent, restart your session, which forces Claude Code to reload. One possible reason for the gap is that the file watcher missed the edit.